A grants specialist who uses Claude at home tries the same login on her agency laptop, and it does not work. Her administrator, meanwhile, wonders whether he needs a rule to keep work logins and personal logins from crossing over.

In Claude for Government the two kinds of account are separate in both directions. A personal Claude account cannot sign in to Claude for Government, and a Claude for Government account cannot sign in to `claude.ai`. There is no shared sign-in surface to restrict.

The specialist needs her Claude for Government account to use Claude Desktop at work. That sign-in happens in her default browser, which must reach the agency's Claude for Government service hostname, the Claude for Government sign-in service, and the agency's identity provider. None of the hosts used for sign-in are under claude.ai or anthropic.com.